**Q: Porting a Python admin script for Claude Enterprise plugins to Go, maybe Java later. What's the entry point in those SDKs, and must I set the version header myself?**

The Plugins API lives under the organization namespace in every SDK, spelled to fit the language. Your Python script uses `client.organization`:

```python
client = anthropic.Anthropic()
plugins = client.organization.plugins.list(owner_type="organization", limit=20)
```

In Go and C# it is `client.Organization`. Java and Rust use a method call, `client.organization()`, and PHP uses `$client->organization`. On the command line, the `ant` CLI groups the same endpoints under `ant organization`.

You do not set the version header. Both the SDKs and the CLI send `anthropic-version` automatically. You still supply an Enterprise Admin API key.